A technical lead at a live-events company is reviewing how a demo sets up its assistants, and she especially wants to know how fees and the printed ticket price are treated. In the entertainment example of the anthropics/commerce-agents repository, `api/agent_config.py` holds the two agent configs, one for the storefront and one for the merchant portal. Four choices are made there. Disclosures are turned on. Analysis is turned off. `domain_rules` carries the rules for venue naming and for account values. The fee lines and the face value are placed in `protected_fields`, which is the setting that answers her question. The same file is where she would look to confirm the other three choices, since both configs live in it.